Priya leads a four-person team that maintains a recipe app, and one morning a teammate mentions that the libraries they use to call Anthropic's API have jumped to new version numbers. She wants to know what happened and where to start reading before anyone touches the code.

Anthropic's changelog announced that API version 2026-10-21 was out, and that it came together with new major versions of the client SDKs (the language libraries for calling the API) and the ant CLI (the command-line tool). That joint release explains the new numbers her teammate saw.

For the work itself, the changelog points to a migration guide that walks users through the upgrade. Priya's starting point is that guide, which she assigns to the teammate who will plan the move to API version 2026-10-21.